**Q: We kept the same Claude model and the same settings, and only reworked the agent loop and asked for shorter replies. Why would quality need rechecking?**

The model is the same, but its inputs and outputs are not. On the Claude API, reducing input tokens, changing the agent loop and reducing output tokens form one family of latency levers, called loop and output changes. What defines the family is that each member changes what the model sees or what it writes.

Your two edits both belong to it: one reworks the agent loop and the other cuts output tokens. Either can shift results even with the model and settings untouched, so run the reworked agent against your eval, the test cases you use to judge answers, before keeping the change.